# Comparing tfcompat, Its Tests, and tfcompattest

Three related pieces in `tools/tfcompat` of anthropics/terraform-provider-anthropic examine different subjects.

| | Subject | How it starts |
| --- | --- | --- |
| `tfcompat` | Two checkouts of the provider, OLD and NEW | `tfcompat OLD NEW` |
| The tool's own tests | The small provider in `internal/toy` | `go test ./...` |
| `tfcompattest` | Any plugin-framework provider | That provider's own Go tests |

**The tool itself** has Terraform validate and plan identical generated workspaces under both providers, offline, and reports what NEW treats worse than OLD. It is blind to anything that calls the API, which covers `Configure`, read, create, update, delete, and import. It also cannot detect the contents of files that the provider reads, and it says nothing about Terraform versions other than the one it ran with.

**The tool's tests** check `tfcompat` rather than the Anthropic provider. They consist of a mutation table in `tfcompattest/toy_test.go`, in which every row pairs a single change with the findings that change must produce. A new class of break that the tool catches should get its own row. The run lasts about a minute and needs Terraform 1.15.0 or later; without `terraform` on the `PATH`, the tests skip.

**The `tfcompattest` package** takes those same cases to other providers built on the plugin framework. To use it, a provider adds a `require` and a `replace` for the module and follows the example found in `tfcompattest/kit.go`.